Emeka is rolling out Claude Desktop at a software company. The engineering pilot group should get loose settings, everyone else tighter ones, and the overseas office needs a different inference endpoint. So far he has been retyping values each time and keeping screenshots of the old ones.

Claude Desktop's configuration window (**Developer → Configure Third-Party Inference…**) can hold several named configurations. The picker in the top-right of the window creates, duplicates and switches between them, so he can keep a permissive pilot configuration, a restricted one for the broader rollout, and per-region variants together.

**Apply Changes** and **Export** act on whichever configuration is selected, so he checks the picker before clicking either. In his MDM (device management tool), he scopes each exported profile to the matching device or user group.